Parents can tap "wind down" in a bedtime-story app, which inserts a mid-conversation instruction asking Claude for calmer, shorter scenes. The developer knows the instruction will be swallowed when the app condenses the story so far, and needs to know where to put it back.

With on-demand compaction (beta, header `compact-2026-09-04`), a `compaction` block replaces the summarized messages, including any `role: "system"` messages among them. An instruction or per-message effort level that still matters must be repeated, and the next request's `messages` are ordered this way:

1. The `compaction` block, exactly as returned.
2. The next new `user` turn.
3. A `role: "system"` message restating the wind-down instruction.

That system message then stays in the history on every later request. Apps that keep turns after the block should check the separate placement guidance for changing the system prompt or tools.